**Changing which tools the main conversation has**

On Claude Code v2.1.331 or later, a mod (a plugin with a hooks module) can send a changed tool list to the main conversation, with the consequence that the prompt cache starts over. Two pieces are involved. One is the value below, and the other is a call to `$.ui.invalidate('tool.offer')`.

```js
{ isOffered, breakPromptCache: true }
```

The hook that returns this object is the mod's `tool.offer` hook.